**No full report viewer on this machine. How do I get `cost_usd` for my hill-climbing rows, and what about prompt-cache tokens?**

You work it out yourself when you report. In the `/claude-api hillclimb` eval loop, the full report viewer derives `cost_usd` for each `results.jsonl` row whenever the viewer is on disk. Without it, take each row's `model` and `usage` (plus `judge_model` and `judge_usage` if present) and apply the current prices for that model.

Price cache writes at 1.25× the model's input rate. Cache read pricing differs from model to model, so use the figure for the model named in the row. These per-row costs feed the `$/run` and `spend` values in the status table.